Version 0.1.0-alpha.1 of the Anthropic Ruby SDK (anthropic-sdk-ruby), released 2025-04-08, added four API features related to message content. It introduced message token counting, support for PDFs, citations, and URL source blocks. The URL source blocks applied to both images and PDFs, so a Ruby program could point to either kind of file by its URL.